**Q: What tells the Helm chart for a Claude Enterprise MCP tunnel which Secret has the connect token? I assumed the name was fixed.**

A: It's a value you set: `tunnel.connectTokenSecret` holds the name of the Kubernetes Secret that the install reads its connect token from. When you create the Secret yourself, a token replacement means pointing that value at a new Secret:

1. Record the name currently in `tunnel.connectTokenSecret`.
2. Put the new Secret's name there.
3. Apply the change.
4. Wait until no old pod is left and each new pod is Ready, meaning connected to Anthropic.

The recorded name matters, because you set it again if the new pods don't become Ready.